# Dialogue: a developer asks for a fresh tunnel token

Priya and Marco maintain an MCP tunnel, which carries Claude Platform traffic to MCP servers inside their private network. MCP tunnels are a research preview, and access has to be requested. Priya holds the developer role in their organization, and Marco holds the admin role.

**Priya:** We're due to replace the tunnel token. I planned to archive the tunnel and build another, but I can't change anything in the Claude Console.

**Marco:** That's your role. A developer can view the MCP tunnels page and a tunnel's details. Archiving, rotating the token and managing certificates need an admin.

**Priya:** Could you archive it for me?

**Marco:** I could, but it would be the wrong tool. An archived tunnel refuses connections straight away and never comes back. We want the same tunnel with a different secret, and **Rotate token** does that. It invalidates the current token and issues a new one.

**Priya:** Won't that drop live traffic?

**Marco:** Rotation doesn't sever cloudflared connections that are already established. I rotate, we redeploy our tunnel stack with the new value, and the old connections drain. The rotation is recorded in our Compliance API activity log.

**Priya:** Where do you start?

**Marco:** At `platform.claude.com/workspaces/default/resources/mcp-tunnels`. Then I check the workspace picker in the sidebar. A tunnel belongs to the workspace that was selected when someone created it, so I pick that one. The same check comes first on the day we really do archive it.

**Priya:** And the button?

**Marco:** It's in the **Connection** section of the tunnel's detail page, with the domain and the token.